Priyanka is a platform engineer whose company runs its workloads on Microsoft's cloud AI service. She wants her Java applications to reach Claude there, to control which executor dispatches the client's work, and to log the address of each outgoing request.

Anthropic Java SDK 2.12.0 (2026-01-29) covered these three wishes on the client side. It added support for Anthropic models on Microsoft Foundry, made the dispatcher executor service configurable, and introduced the `HttpRequest#url()` method. The release also began sending an `X-Stainless-Kotlin-Version` header, so when Priyanka inspects traffic after upgrading and sees that header, it comes from the SDK itself. Applications on 2.11.0 or earlier predate all four changes and need the upgrade to 2.12.0.